A backend developer uses Claude Code every day through his company's Amazon Bedrock account. He assumes the same deployment lets him open Claude in a browser to draft a design proposal, and he asks his manager why he has no access.

Nothing is misconfigured. Among the Claude Code deployment options, only Claude for Teams and Claude for Enterprise include Claude on the web. The Anthropic Console, Amazon Bedrock, Claude Platform on AWS, Google Cloud's Agent Platform (formerly Vertex AI) and Microsoft Foundry do not include it.

If his manager wants developers to have both tools in one package, Claude for Teams or Claude for Enterprise is the fit. A single subscription gives each team member Claude Code and Claude on the web, with centralized billing and no infrastructure setup, and users sign in with claude.ai SSO or email.